A designed binder's developability numbers are read against a yardstick, and Principle 4 of Anthropic's `binder-gauntlet` skill asks that a design's own values be reported against reference values. The references are supplied by a panel of public small proteins whose descriptors were computed from sequences and structures. That panel makes up section 2 of the Binder Gauntlet back-tests page and forms the reference half of the skill's Part B, "developability profile".